**A Claude connector's `resource` value that Entra doesn't recognize**

Suppose someone connects an MCP server to Claude on claude.ai or the desktop app, sign-in goes through Microsoft Entra ID, and Claude reports "Authorization with the MCP server failed". One possible cause is a mismatch at the token request: Claude sends an OAuth `resource` value identifying the server, and Entra finds no Application ID URI on the app that equals it, so it refuses to issue a token. Entra reports this rejection as `AADSTS9010010`, which sometimes appears as `invalid_target` instead.